No single setting switches thinking off across all Claude models. Some models refuse an explicit off switch whatever the effort level: Mythos 5/5.1/5.2, Fable 5/5.1/5.2, Claude Sonnet 5.6, Claude Opus 5.6 and Claude Opus 5.5 all answer it with a 400. Claude Haiku 5.5 and Claude Opus 5 allow it up to `high` effort and refuse it at `xhigh` and `max`. Opus 4.7 and 4.8 allow it. The switch in question is `thinking: {type: "disabled"}`. Claude Sonnet 5.5 has its own form:

```json
{"thinking": {"type": "between_tools"}}
```